Dmitri is the security analyst on call when an alert arrives: something suspicious has been flagged on several cloud resources that his company protects with Eon. He needs to understand the finding and work out which backup is safe to restore.

The Eon plugin for Claude includes a skill named `ransomware-remediation`. It investigates ransomware, malware, and data-anomaly findings on Eon-protected resources. It also builds a remediation playbook to restore affected resources to their last verified-clean recovery point.

Two details in that description matter to Dmitri. The scope is Eon-protected resources, which matches the systems in his alert. The restore target is the last recovery point verified as clean, which answers his question about which backup to use. What the skill builds is a playbook, a plan for carrying out the restoration of the affected resources.